A backend developer at a publishing house is writing a typed wrapper around his company's administrative calls to Claude. He needs a name for the structure that comes back when he looks up someone's ask for a bigger spending cap, and he wants to know whether the call is beta.

The call is Get Spend Limit Increase Request in the Claude API. It belongs to the beta organization part of the API reference, and its return value is a `BetaSpendLimitIncreaseRequest` object. He can name his own type after it and label the wrapper as beta so that teammates know its status. The call he wraps is:

```
GET /v1/organizations/spend_limit_increase_requests/{spend_limit_increase_request_id}
```

In the example response, the JSON form of this object has `"type": "spend_limit_increase_request"`.